**Q: Which bills does the ap-processor skill in Anthropic's Small Business plugin leave out of a proposed payment run, and would I find out?**

Four kinds are excluded automatically from the batch it proposes to pay:

- Bills with unresolved exceptions
- Bills with a low-confidence total
- Anything already paid by card through Ramp or Expensify
- Bills in active dispute

You should find out, because the skill tells Claude to say what was excluded and why. Its Payment Run reference puts the reason in one sentence: "A silently dropped bill becomes a late bill." The made-up worked example in that reference reports three held bills with their reasons: two had quantity variances and one had an unreadable total.